**Pairing session: getting a Ruby call to Claude past two credential problems**

Two developers are using Claude Code to build a script on the Anthropic Ruby SDK, gem 2.22.0.

**Mara:** It ran earlier, and now every call gets a 401. I signed in with `ant auth login`.

**Dev:** Check `ant auth status`. Has the `expires` time gone by?

**Mara:** It has. Is my sign-in dead?

**Dev:** No, it's still good. Through at least 2.22.0 the gem only reads that sign-in and never renews it. Running `ant models list` does the renewing, so you don't need a key for this.

**Mara:** I'll have Claude Code run it.

**Dev:** Type it yourself at the prompt as `! ant models list`. When the Bash sandbox is on, a run started by Claude Code can't save the new token, and you may end up signing in again. If the command fails, use `! ant auth login`.

**Mara:** That fixed it. Now, the shared build machine uses an API key instead, and that key isn't scoped to a single workspace.

**Dev:** Then each `create` call has to name a workspace:

```ruby
message = client.messages.create(
  model: :"claude-opus-5-6",
  max_tokens: 16000,
  workspace_id: "wrkspc_...",
  messages: [
    { role: "user", content: "What is the capital of France?" }
  ]
)
```

**Mara:** So it's the ordinary request for Claude Opus 5.6, with the model as a Symbol, `max_tokens` and `messages`, plus one line.

**Dev:** Yes, and that line goes on every `create`, not only the first.